Two compiler errors are blocking a game developer who is adding Zoom meetings to a Windows desktop launcher in Visual Studio. One complains about `uint32_t` and `AudioType`, and the other reports an abstract class error on her listener class. The partner-built Zoom plugin's skill for the Zoom Meeting SDK for Windows covers both in its table of common issues. For `uint32_t` or `AudioType` errors, the fix is to correct the include order, with details in the skill's `troubleshooting/build-errors.md`. Several of the skill's code examples put these two headers ahead of the SDK headers:

```cpp
#include <windows.h>
#include <cstdint>
#include <meeting_service_interface.h>
```

For the abstract class error, the fix is to implement all virtual methods of the interface her class derives from; `references/interface-methods.md` covers the required ones. The skill's meeting listener example gives empty bodies to the methods that it doesn't use.